**Configuring the model behind terminal coding work**

A developer who writes, reviews, and ships code with Claude in the terminal may want a say in how the model is set up for that work. Anthropic's product for this kind of coding, Claude Code, makes the model something that can be configured. The name for this area of the product is model configuration, which is also the phrase the Claude Help Center uses for it.